Twenty minutes per lead is the slot that Anthropic's Small Business plugin proposes when setting aside time for the day's sales calls. Nothing is written to the calendar at first. The owner sees a list of suggested entries for the chosen date, each reading `{time slot} — Call: {Contact Name} ({Company})`, and picks which ones to keep; events are created only after that confirmation. This is step three of the plugin's `call-list` skill.